An automation script for a dry-cleaning pickup service captures command output with `$(...)`. When a lookup fails, the variable holds no explanation, and the developer cannot tell a missing agent from any other problem.

The `ant` CLI sends Claude API errors to stderr, not stdout, and the command exits with code 1. The report starts with the method, the URL and the response status, and the response body follows. For an agent ID that does not exist, the first line reads:

```text
GET "https://api.anthropic.com/v1/agents/agent_011CZZVDfwpymJkThABEftc3": 404 Not Found
```

The script can branch on the exit code and save stderr for diagnosis:

```bash
if ! AGENT=$(ant beta:agents retrieve --agent-id "$AGENT_ID" 2>error.log); then
  cat error.log
fi
```

After a failure, `error.log` contains the request line and the body together.